A setting kind in Claude for Government Config decides how a setting's values combine across the chain of levels, which runs from the Anthropic default through the tenant, tenant-wide group settings, the organization, and organization group settings. There are four kinds: simple value, restriction, collection, and product switch. Each setting on the Config page has one of them, and its kind is fixed.